Cursors in SEP-3415, the Model Context Protocol (MCP) Events extension created 2026-10-05, are opaque, server-defined positions that let a client resume after a disconnect. A cursor represents "now" and forward. As a result, the extension has no mechanism to replay events that happened before the subscription was made: durable subscriptions with replay from before subscription time are out of scope for this revision. Guaranteed delivery is likewise outside the scope of this revision.